Under 3,000 words, and ideally 1,500-2,000, is the length that Anthropic's plugin-dev skill-development skill sets for the main file of a Claude Code plugin skill. Into that space go the most common use cases, quick reference tables, essential procedures and workflows, an overview with core concepts, and pointers to the skill's references, examples and scripts. This content is loaded every time the skill triggers, and the file holding it is SKILL.md.